A privacy program manager is refreshing a training slide that shows which US states have broad privacy statutes, and last year's count looks too low. The Privacy Currency Watch file in the privacy-legal plugin of Anthropic's claude-for-legal repository gives her a dated starting point.

As of May 2026, it listed 20 states with comprehensive privacy laws in force or imminent: California (CCPA/CPRA), Virginia, Colorado, Connecticut, Utah, Iowa, Indiana, Tennessee, Montana, Oregon, Texas, Florida, Delaware, New Hampshire, New Jersey, Kentucky, Maryland, Minnesota, Nebraska and Rhode Island. The list mixes laws already in force with imminent ones. Because "The map grows every year", the file directs her to the IAPP state law tracker for current effective dates and the most recent additions.